People who want to create Duvo automations, keep watch on them and manage them while working in Claude have a plugin for the job in the Claude marketplace. The listing sits at the address claude.com/marketplace/plugins/duvo-mcp, offers an "Add to Claude" link, and goes by the name Duvo.